# A conversation about one bucket and two keys on Claude Platform

Priya manages cloud storage, and Tomás manages encryption keys. Their Claude Platform workspace will write to a bucket the company owns (customer-owned storage) and will also use a customer-managed key (CMEK), a key held in the company's key management service that Anthropic encrypts data with.

**Priya:** I created a key when I set up the bucket and roles. Can you attach that one to the workspace?

**Tomás:** No, it has to be a different key. Yours encrypts the bucket. The customer-managed key is separate, and it's the only one that gets attached.

**Priya:** So every object in my bucket is under both keys?

**Tomás:** Only Sealed Safety Data. Anthropic encrypts that content under the customer-managed key, writes it to the bucket, and your storage service encrypts the object again under the bucket's key. Transcripts and Safety Cases get just the bucket's key.

**Priya:** Suppose you disable your key and mine stays healthy.

**Tomás:** Once mine stops working, Anthropic can't decrypt the stored Sealed Safety Data. The state of your key makes no difference, because the content was encrypted under mine before it ever reached the bucket.

**Priya:** How quickly?

**Tomás:** Within about an hour of disabling it, Anthropic can no longer decrypt what my key protects.

**Priya:** Does the bucket empty out?

**Tomás:** Nothing is deleted. Revoking or disabling the key also can't undo reads that already happened, and a small set of records was never under my key to begin with.

**Priya:** And the transcripts?

**Tomás:** My key doesn't encrypt Transcripts or Safety Cases in the bucket, so their encryption depends on yours alone.